The configured number for a limiter such as `requests_per_minute` or `input_tokens_per_minute_cache_aware` can be read in Terraform as a pair of attributes. A string called `type` says which limiter is meant, and a number called `value` gives the limit configured for it. These pairs are the elements of `items.limits`, returned by the `anthropic_rate_limits` data source in the public beta Anthropic Terraform provider.

```hcl
data "anthropic_rate_limits" "org" {}

output "first_limit" {
  value = {
    type  = data.anthropic_rate_limits.org.items[0].limits[0].type
    value = data.anthropic_rate_limits.org.items[0].limits[0].value
  }
}
```